# How `"drop_block"` treats old and new thinking across requests

`prefix_mismatch_behavior: "drop_block"` (beta header `thinking-binding-controls-2026-08-01`) makes the Claude API discard only invalid thinking blocks on preserved-thinking models such as `claude-fable-5-1`. Take a single change that invalidates blocks 1 and 2. Each later request drops those two, while block 3, block 4 and other thinking produced afterward are kept. A change made on every turn is different: each turn loses the earlier turns' thinking, and the cost increase recurs. Run evals on your own workload before depending on the setting.